Unions and enum-like classes are the exceptions to the builder convention in the Anthropic Java SDK for the Claude API. Most request and response classes provide a builder and `toBuilder()`, but these two kinds have neither. A union is created by calling one of its static methods, such as `ContentBlockParam.ofText()`. An enum-like class such as `Model` supplies constants, and its `of()` method covers a value that has no constant.

```java
import com.anthropic.models.messages.Model;

Model model = Model.CLAUDE_OPUS_5_6;
```